**Q: Once domain experts have signed off on the reference answers, the key is final, isn't it? Our Claude API shopping assistant eval includes questions about product prices.**

Sign-off makes a key correct as of that day. Gold answers, the references your grader compares outputs against, can expire when they depend on live facts such as prices, dates, API responses or library versions. If a price has changed since the review, an assistant that reports today's figure is marked wrong against the old one, and the score drops for a reason unrelated to the model. For every case tied to a live fact, know when its gold answer was last verified, and check that date before trusting a failure on it.